# Worked example: pointing a colleague to the right tool and tutorial

Priya manages a small events team. Her colleague Tomas has written a rough draft of a conference recap in Word, and he needs a finished version to circulate. He asks her two things: whether Claude can help with a document that already exists in Word, and whether there is a short way to learn how.

Her answer to the first question is Claude for Word. She explains that it works with the user directly in their document, so Tomas and Claude would be working in the recap that he has already started. She adds that his situation matches a use the product supports, which is turning a rough draft into a polished, finished document. He would not have to leave Word to get from one to the other.

For the second question, she sends him to Claude Academy, which offers a video tutorial on exactly this task:

| Detail | Value |
|---|---|
| Title | "Claude for Word: Turn a draft into a finished document with Claude" |
| Format | Video |
| Length | 7 minutes |
| Product covered | Claude for Word |
| What it shows | How a rough draft becomes a polished, finished document, with the work staying in Word |

Tomas sets aside seven minutes for the video. His plan afterward is to return to the recap and use Claude for Word to bring it from draft to final form in the same document.